**Q: I'm new to Claude plugins and want to see exactly what FMP comes with before adding it. How many tools does it have, and what are they called?**

The FMP plugin, which provides financial market data and is listed in the Claude marketplace, shows 24 tools. In the listed order and spelling, they are `ESG`, `Fundraisers`, `analyst`, `calendar`, `chart`, `commitmentOfTraders`, `commodity`, `company`, `crypto`, `directory`, `discountedCashFlow`, `earningsTranscript`, `economics`, `etfAndMutualFunds`, `forex`, `form13F`, `indexes`, `insiderTrades`, `marketHours`, `marketPerformance`, `news`, `quote`, `search` and `secFilings`. Only `ESG` and `Fundraisers` begin with a capital letter; the other 22 names start in lowercase. Through this suite of tools, FMP delivers both real-time and historical financial data.